Aiko's Model Context Protocol (MCP) client asks a server for a long list, and repeating the request never gets her past the first batch of results.

She needs the `cursor` field of `PaginatedRequestParams`, the common params for paginated requests in the MCP 2026-07-28 schema. A cursor is an optional string, an opaque token that represents the current pagination position. When one is provided, the server should return results starting after it. The `_meta` field, a `RequestMetaObject`, is required whether or not a cursor is sent.

```json
{
  "_meta": {
    "io.modelcontextprotocol/protocolVersion": "2026-07-28",
    "io.modelcontextprotocol/clientInfo": {
      "name": "ExampleClient",
      "version": "1.0.0"
    },
    "io.modelcontextprotocol/clientCapabilities": {}
  },
  "cursor": "eyJwYWdlIjogMn0="
}
```

Because the token is opaque, Aiko's client sends the string as it is and makes no attempt to interpret it.